**The "mannered prose" instruction for Claude Fable 5.1**

Mannered prose is writing that substitutes metaphor and flourish for direct statement, such as "a dial worth turning" in place of "a parameter worth varying." An instruction that defines this anti-pattern helps reduce dense prose from Claude Fable 5.1. Put it in a user message, which is the preferred location, or in the system prompt. A full version explains the pattern, gives examples, and tells the model to use a literal phrase when one is available. A short version also tends to work:

```text
Please remove all mannered prose.
```